**Export and import between computers**, the Claude for Government setting that lets members move their Claude Desktop data in a zip file, needs no device rollout. After an administrator turns it on and saves the change in the admin portal, nothing has to be pushed to members' machines. Claude Desktop checks for changes when it launches and also while it runs.